# Runbook: After the Two `drop_block` Runs Finish

Follow these steps when validating a preserved-thinking migration on the Claude API (Claude Fable 5.2 and 5.1, Claude Mythos 5.2 and 5.1, Opus 5.5+, Sonnet 5.5+, Claude Haiku 5.5). Preserved thinking means the API verifies a replayed `thinking` block against the conversation that produced it; with `drop_block`, reasoning after an edited turn is dropped instead of the request failing. At this point you hold Arm 1 (the original harness's existing score), Arm 2 (original harness, `drop_block` set) and Arm 3 (fixed harness, `drop_block` set).

1. **Confirm the slice replayed thinking.** If it replayed none, the zero counts mean nothing, so stop here.
2. **Sort the entries into two piles.** One pile is `prefix_binding_mismatch`. The other is model-check entries, which relate to switching models mid-conversation. Tally them apart; the second pile has no bearing on Arm 3's prefix target.
3. **Attach Arm 2's drops to outcomes.** Match each response's `input_transformations` to its conversation's score and token usage. The result shows whether losing reasoning came with worse scores or heavier token use, and the size of that gap.
4. **Test Arm 3 twice.** First, the slice must contain no `prefix_binding_mismatch` entries. Second, the score must sit within noise of Arm 1. Both are required.
5. **Fill in one row per traffic class.** Place three scores, the token usage and two drop counts next to each other:

| Traffic class | Arm 1 / 2 / 3 scores | Token usage | Drops, Arm 2 | Drops, Arm 3 |
|---|---|---|---|---|
| (class name) | | | | |

For the drop columns, identify each block by its `signature` (a `redacted_thinking` block by its `data`), since a `path` shifts when history is truncated or compacted.